The Investment Banking Plugin is a set of investment banking productivity tools published by Anthropic in its GitHub repository anthropics/financial-services, also titled Claude for Financial Services. It sits at `plugins/vertical-plugins/investment-banking`. Its tools serve four kinds of work: equity research, valuation, presentations, and deal materials. The repository states that nothing in it constitutes investment, legal, tax, or accounting advice.